A deprecation notice on October 28, 2025 set February 19, 2026 as the retirement date for a Sonnet model on the Claude API, and that retirement has happened. Anthropic recommends sending the affected workloads to `claude-sonnet-5-5`. They are the workloads that call `claude-3-7-sonnet-20250219`, the ID of Claude Sonnet 3.7, which is no longer available for use there.